**CVP approval came through yesterday. Why can't I reach Claude Mythos through our cloud provider yet?**

That delay is expected. Access to Claude Mythos on cloud partners begins about five business days after you're approved for the Cyber Verification Program (CVP), not on the day of approval.

If your organization has a committed contract with Anthropic, you also have two things to do. Your account team will send a short form, which you complete first. Then you accept the private offer in your cloud marketplace. Anthropic provisions Mythos once both steps are finished, so an unsent form or an unaccepted offer will hold up your access.